The AWS KMS console and the AWS CLI are the two tools for creating a key for Claude customer-managed encryption keys (CMEK). Either can place the key in any AWS commercial region, with `us-east-2` giving the lowest latency. Creating a key is also optional: one that already exists in AWS KMS can be used after its key policy is replaced.